Four methods need `await` when a raw response is fetched through `.with_raw_response` on the async client of the Anthropic Python SDK: `.json()`, `.text()`, `.read()` and `.parse()`. The object that carries them is an `AsyncAPIResponse`. Synchronous code receives an `APIResponse`, which offers the `httpx2.Response` beneath it as `.http_response`.

```python
import asyncio
from anthropic import AsyncAnthropic

client = AsyncAnthropic()


async def main() -> None:
    response = await client.messages.with_raw_response.create(
        max_tokens=1024,
        messages=[{"role": "user", "content": "Hello, Claude"}],
        model="claude-opus-5-6",
    )
    message = await response.parse()
    print(message.content)


asyncio.run(main())
```